`tool_search_tool_regex_20251119` and `tool_search_tool_bm25_20251119` are variants of the tool search tool, a server tool on the Claude API. Each is a different search algorithm. They were released together, and neither replaces the other. The `type` field also accepts the undated aliases `tool_search_tool_regex` and `tool_search_tool_bm25`, each of which resolves to the latest dated version.